**Why a quiz might stay closed until midnight Pacific**

If a Claude Academy quiz won't open again until midnight US Pacific time, the number of attempts isn't the reason, since learners may try a quiz as often as they like. Under ordinary conditions the next attempt is available straight away, with no waiting period. The wait until midnight applies to someone who has hit Academy's cap on the course awards earned through quiz passes, the daily limit on completion badges.